An agronomy startup's frost-alert writer runs on Azure, and its developer needs the value that tells Anthropic "this particular service may call Claude". She searches the directory's app registrations for the service's identity and finds nothing.

That is expected: a managed identity has only a service principal in Microsoft Entra ID, with no app registration. For Workload Identity Federation (WIF) with the Claude API, the resource can use either kind of managed identity. In the Azure portal she opens the resource, goes to **Identity**, and turns on **System assigned** or attaches a user-assigned identity.

The value she wants is the **Object (principal) ID**. It appears on the resource's **Identity** page, or for a user-assigned identity on the managed identity resource's **Overview** page. This GUID is issued as both the `sub` and `oid` claims of the token, and the Anthropic federation rule matches on it.